`anthropic_access` activities leave automated processing out by design. In Access Transparency, this event type records human views of covered content by Anthropic personnel and nothing else. Anthropic's automated safety systems and classifiers keep processing customer content during normal operation without generating any such activity. When the feed holds no events, the valid conclusion is that no person at Anthropic viewed the covered content. It is not evidence that automated systems skipped it.